Finance wants a weekly figure for a new patch-notes summarizer at a verified game-hosting company. The developer expects about 2 million tokens sent and 400,000 tokens returned each week, and nobody reads the summaries until Monday.

On Claude Mythos 5.1, which requires verification, input is priced at $10 per million tokens and output at $50 per million tokens. The input comes to $20 and the output to another $20, for $40 a week. Output tokens cost five times as much as input tokens, so a small volume of replies matches the cost of a much larger volume of prompts.

Since the results are not urgent, the Batch API fits. It discounts both input and output by 50%, which brings the same workload to $20 a week.